An Amazon seller of kitchen gadgets watches ad costs climb while orders stay flat. Somewhere in hundreds of keywords and products, money is leaking, and she lacks the hours to hunt for it line by line.

Wasted-spend and anomaly analysis is part of Adspirer Marketing Analytics & Attribution, a plugin in the Claude marketplace. Its listing describes three functions. It surfaces keywords, ad sets, ASINs (Amazon's product identifiers) and placements that spend without converting. It flags sudden shifts in cost per click or conversion rate. It also compares performance against prior periods.

The seller could ask which ASINs are spending with no conversions and how this period differs from the last. All of this analysis is read-only, so the plugin reports the leak but cannot pause or change the ads behind it.